Dmitri, an identity administrator at an engineering firm, wants Claude activity for one access group. His records hold only the group's plain UUID, and a colleague moved out of that group at midday on the date he's checking.

List User Activity (`GET /v1/organizations/analytics/users`, in the Claude API's beta organization analytics API) handles both points through `filter[]`. For `rbac_group_id`, it accepts either the tagged id (`rbac_group_...`) or a bare group UUID, so his value works as is. The other dimensions take tagged ids: `claude_proj_...` for `project_id` and `user_...` for `user_id`.

```http
GET /v1/organizations/analytics/users?date=2026-03-02&filter[]=rbac_group_id:{id}
```

Matching uses time-of-usage attribution: anyone who held the group at any point during a covered UTC day is included, so the colleague who left at midday still appears for that day. The call requires a Claude Enterprise plan and a `read:analytics` key.